**Someone on my team claims that every cloud offering Claude's classifier refusals has them for Managed Agents as well as the Messages API. Can I rely on that for Google Cloud or Bedrock?**

That claim is wrong. A classifier refusal is the response that Claude returns when a safety check declines a request, and just two platforms list it for Managed Agents: the Claude API and Claude Platform on AWS. The status is beta on both.

The other platforms list classifier refusals for the Messages API alone:

- Amazon Bedrock
- Amazon Bedrock (bedrock-runtime)
- Claude Models on Google Cloud, Anthropic managed and Google managed
- Microsoft Foundry, hosted on Anthropic and hosted on Azure

So for Google Cloud or either Bedrock platform, the support that you can plan around is the Messages API's.